**Which repository works for a first Claude Code self-hosted test session?**

*Q: The box already has an SSH key that can clone our private repo. That covers the test session on the self-hosted runner, right?*

An SSH key alone isn't enough. The runner in a Claude Code self-hosted environment, the process that executes cloud sessions on your host, clones the repository's `https://` URL.

For the test session, choose one of two kinds of repository: a public one, or one that the host can already clone by its HTTPS URL without being asked for credentials. If the clone has to go over SSH, you need to rewrite the git URLs. Self-hosted environments are in public beta on Team and Enterprise plans.